**Non-default corpus tiers in the knowledge-wiki quickstart**

The knowledge-wiki quickstart in anthropics/claude-quickstarts offers four corpus tiers (selectable sets of filings) besides the default `core`:

- `quickstart`: 8 short deal-window filings, for a first look at the mechanics.
- `mini`: 26 of the smaller deal-window filings, giving more documents but less text than `core`.
- `standard`: 37 filings, described as the larger room.
- `full`: all 42 filings in the deal window, which leaves out the FY2022 annual report that `core` includes.